# How to Use `Context` in a FastMCP Tool

FastMCP is the high-level framework in the official Python SDK for the Model Context Protocol (MCP). According to the mcp-builder Python guide in Anthropic's anthropics/skills repository (`skills/mcp-builder/reference/python_mcp_server.md`), FastMCP can automatically inject a `Context` object into a tool, which gives it logging, progress reporting, resource reading and user interaction.

1. **Import it and declare it.** Import `Context` alongside `FastMCP`, then add a `ctx: Context` parameter to the tool's signature.

```python
from mcp.server.fastmcp import FastMCP, Context

mcp = FastMCP("example_mcp")

@mcp.tool()
async def advanced_search(query: str, ctx: Context) -> str:
```

2. **Report progress on long operations.** The guide lists `ctx.report_progress(progress, message)` for this. Its search tool calls it before the search and again afterward.

```python
await ctx.report_progress(0.25, "Starting search...")
results = await search_api(query)
await ctx.report_progress(0.75, "Formatting results...")
```

3. **Write logs.** The logging methods that the guide lists are `ctx.log_info(message, data)`, `ctx.log_error()` and `ctx.log_debug()`.

4. **Ask the user for missing input.** With `ctx.elicit(prompt, input_type)`, a tool requests additional input from users. The guide's `interactive_tool` uses it for sensitive information and passes the answer to its API call.

```python
api_key = await ctx.elicit(
    prompt="Please provide your API key:",
    input_type="password"
)
return await api_call(resource_id, api_key)
```

5. **Read from the server.** The guide gives `ctx.fastmcp.name` as the way to access server configuration, and its example stores the value in `server_name`. It lists `ctx.read_resource(uri)` for reading MCP resources.

In these snippets `search_api` and `api_call` are stand-ins that the guide does not define.